**Decision guide: adjusting the Claude and MongoDB RAG notebook**

The Claude Cookbook tutorial "How to build a RAG system using Claude and MongoDB" (published March 6, 2024; Python on Google Colab) builds a retrieval-augmented generation chatbot over tech news. Several of its defaults are worth understanding before you change them.

**Do you want to download more articles?** By default, the `parquet_files` list activates a single file from the Hugging Face tech-news-embeddings dataset: `https://huggingface.co/api/datasets/AIatMongoDB/tech-news-embeddings/parquet/default/train/0000.parquet`. Five more URLs, ending in `0001.parquet` to `0005.parquet`, sit below it as comments. Uncomment them to load additional data.

**Do you want more articles in the database?** Extra files alone will not achieve that, because the notebook trims the DataFrame before embedding:

```python
max_documents = 500
if len(combined_df) > max_documents:
    combined_df = combined_df[:max_documents]
```

The demo stops at 500 documents on account of the VoyageAI API's rate limit, so review VoyageAI's rate limits before you raise `max_documents`.

**Where should the connection string be kept?** The MongoDB Atlas cluster's URI is all that the tutorial needs in order to connect. In Colab, save it as a secret called `MONGO_URI`, which the notebook reads with `userdata.get("MONGO_URI")`. Placing it in a `.env` file or equivalent is the other supported choice.

**Does the target collection hold records that you want to keep?** Ingestion follows four operations: connecting to the database and collection, clearing out existing records, turning the pandas DataFrame into dictionaries, and inserting those dictionaries as a batch. The second operation runs `collection.delete_many({})`, so anything already stored in the collection is removed each time the ingestion step is run as written.